Breaking spend out by Slack channel in the Claude API's beta cost report requires `group_by[]=slack_channel_id`; only then do rows fill in `group.slack_channel_id`. A null value does not always mean the usage came from outside Slack. It also covers usage that predates channel attribution being enabled, and some usage of Claude Tag, the Claude product in Slack, for which no channel was recorded.

```bash
curl -G https://api.anthropic.com/v1/organizations/analytics/cost \
    -H 'anthropic-version: 2026-10-21' \
    -H 'anthropic-beta: analytics-usage-cost-2026-08-24' \
    -H "Authorization: Bearer $ANTHROPIC_API_KEY" \
    -d 'starting_at=2026-09-01T00:00:00Z' \
    -d 'group_by[]=slack_channel_id'
```